**Q: I assumed the Ordinal connector only helps Claude write and schedule posts, so I'd still have to look up the performance numbers myself. Is that the case?**

No, the connector covers measurement too. Claude can pull analytics through the Ordinal connector in three areas that its Claude marketplace listing names: post performance, follower growth and LinkedIn account trends. The tool list includes `ordinal_get_analytics`. Ordinal, a LinkedIn-first social media platform for B2B teams, is listed with a tagline that covers creating, scheduling and measuring LinkedIn content, and the listing says users can go from published post to results without leaving the conversation.